**The real skill-discovery path in an eval**

The skill-discovery path is the mechanism a Claude app really uses to load a skill, an instruction file the agent reads. An eval that goes through it tests the skill's content and also whether the model finds and uses it. The alternative, injecting the file into the system prompt, isolates content quality. Both are valid in `/claude-api hillclimb`, yet they measure different things, so the user picks one and the eval runner has to implement that pick.